Anthropic's ready-made plugins for Claude Cowork cover common roles, including Sales, Product, Legal and Operations. Each one pairs the connectors a role relies on, meaning links to its work systems, with skills, meaning instruction files for the role's core workflows. More plugins can be browsed beyond these four examples. When the ready-made plugins don't have what is needed, building a plugin from scratch is the option.